An agent harness can lose its Claude API prompt cache without touching a word of the prompt. Adding a structured-output format for the final step does it, as does altering a format already set, revising the task budget partway through, or selecting another `speed`. Modifying `thinking` or the top-level `effort` value belongs in the same group, and either is best regarded as a full restart of the cache. These are request-parameter cache-breakers. Stating the model's default `effort` outright is excluded, since it equals leaving the parameter out.